# Advice column: a computer use bill on Claude Opus 4.6

**The letter.** "We automate a legacy accounting application with Claude Opus 4.6 and the `computer_20251124` tool. I set `effort` to `max` for safety and the token spend is high. My plan is to disable thinking and to declare `computer_toolset_20260801` next to the current tool so that we can compare them. Is that sound?"

**The reply.** Each part of the plan needs a change.

Start with `max`. Anthropic's internal benchmarking of `computer_20251124` advises against it on Claude Opus 4.6 and Claude Sonnet 4.6, since it raises token cost and leaves accuracy on UI tasks no better. The suggested default for both models is `medium`, the level with the best accuracy-to-cost ratio.

Disabling thinking is not the way to save output tokens either. On these two models, `low` effort uses fewer output tokens than having thinking off altogether, because fewer errors mean fewer repeated attempts. For a loop where cost is the main concern, `low` is a strong candidate.

| Model with `computer_20251124` | Suggested default | When cost matters most |
| --- | --- | --- |
| Claude Opus 4.7 | `high` | `low`, also for high throughput |
| Claude Opus 4.6 | `medium` | `low` |
| Claude Sonnet 4.6 | `medium` | `low` |

The comparison can't be run the way you describe. A `computer_toolset_20260801` entry is not allowed in a request that has a `computer_20251124` entry, nor beside any other tool named `computer`. In addition, Claude Opus 4.6 supports computer use only through `computer_20251124`, with its beta header. Testing the toolset takes separate requests and a model that accepts it, such as Claude Opus 5.5 on the Claude API. When you write that entry, omit `name`: the toolset version fixes the member names, and including the field returns an `invalid_request_error`.